**Reviewing a pull request that adds token pacing to an agent**

Four items deserve a look when a colleague's change asks Claude to pace its token use across an agentic loop. The call should go to the Messages API. The model has to support the feature, as Claude Sonnet 5.6 does. The request must carry the beta header `task-budgets-2026-03-13`. Finally, the allowance needs to be 20,000 tokens or more, since every supported model answers a lower figure with a 400 error. That figure is `task_budget.total`, spelled `taskBudget.total` in the Java and PHP SDKs and `TaskBudget.Total` in the C# and Go SDKs.